**Disable, revoke, delete: are they interchangeable?**

*Q: Cleaning up in AWS KMS. For the key attached to our Claude Platform workspace, does it matter whether I disable it or delete it?*

It matters a great deal. That key is your customer-managed key (CMEK), which Anthropic uses to encrypt your data. If you disable or revoke it, Anthropic can't decrypt what it protects once it stops working, but you can later re-enable the key or restore Anthropic's access to it. Deleting the key can't be undone.

Since attaching a key is permanent, Anthropic recommends learning three things before you attach one: what revoking or disabling the key does, what the key encrypts, and which features the key turns off.